**Batch action: three execution rules**

"Batch action" is the term for several computer use calls that Claude returns in a single turn through `computer_toolset_20260801` on Claude Platform. Your application follows three rules with one. Run the calls in the order they appear. Answer every call with its own `tool_result`. Once one call fails, don't execute those after it, because Claude planned the later actions on the assumption that the earlier ones succeeded. An agent loop that can handle only one action per round trip can set `disable_parallel_tool_use` to `true` in `tool_choice`, which limits Claude to at most one member call per turn.